A digital program manager at a hospital group has run an AI trial that staff liked, but it has never become a working system. She wants a firm that will build the production version together with her team and that knows her industry.

Aivar Innovations Private Limited, a Preferred partner in the Claude Service partners directory, presents itself for this stage. It calls itself a "co-build AI studio that takes enterprises beyond pilots to production." According to its entry, it builds governed agentic systems, enterprise AI and cloud-native platforms with built-in compliance for BFSI, healthcare and other regulated industries.

Healthcare is named in that list, so the firm is a candidate for her shortlist. The claims are Aivar's own. She can read them under "Preferred partners" at claude.com/marketplace/service-partners and use the link there to learn more.